**What happens when a file lands under `review-cases/`?**

Suppose a new file appears under `review-cases/` in a platform's bucket, or an existing file under `review-notices/` is updated. If Pub/Sub notifications are set up on that Enterprise Frontier Safeguards (EFS) bucket, either event produces a message on a topic named `efs-cases`. One more step is needed before the team gets an alert: creating a subscription that serves its on-call or ticketing tool. This applies to platforms offering EFS, a beta feature, on Claude models on Google Cloud.